A city library's agent compiles a new-arrivals list on a timetable. After one run hit a rate limit, the developer wrote a script to switch the schedule back on after any failure. She isn't sure which failures actually switch it off.

A scheduled deployment in Claude Managed Agents is not paused by recoverable failures, and rate limits are among those. It pauses on request, or automatically when a scheduled run fails with an unrecoverable error, such as an archived subagent or an archived environment. Either way the webhook `deployment.paused` fires, so she can subscribe to it and investigate rather than guess.

Related events are `deployment.unpaused` (the schedule resumes), `deployment.created`, and `deployment.updated` (properties such as the schedule changed). Webhooks are in beta on the Claude API and Claude Platform on AWS.